An outdated entry can be erased from a stored note without rewriting the file. With the Claude API memory tool, Claude names the file in `path` and the unwanted text in `old_str`, and sends no replacement:

```json
{
  "command": "str_replace",
  "path": "/memories/todo.txt",
  "old_str": "- Review memory tool documentation\n"
}
```

Adding a `new_str` field would swap the text instead of removing it. In both cases the application that runs the request is advised to return `The memory file has been edited.` plus a line-numbered snippet of the result. Both edits are forms of the `str_replace` command.